An engineering director wants to see what her developers produce with Claude Code and how often they keep its edits, and her surveys get few replies. The `claude_code_metrics` object in the Claude API's List User Activity endpoint, `GET /v1/organizations/analytics/users`, reports both per user. It needs a Claude Enterprise plan and an API key with the `read:analytics` scope.

Output lives in `core_metrics`: `artifacts_created_count`, `commit_count`, `distinct_session_count`, `pull_request_count`, and `lines_of_code`, which holds `added_count` and `removed_count`. Acceptance lives in `tool_actions`, where `edit_tool`, `multi_edit_tool`, `notebook_edit_tool` and `write_tool` each have this shape:

```json
"edit_tool": {
  "accepted_count": 0,
  "rejected_count": 0
}
```

Reading `claude_code_metrics.tool_actions.edit_tool` gives her the accepted and rejected counts for one tool, which she can compare side by side.